Michał Nedoszytko, MD, PhD, is a cardiologist at Cliniques de l'Europe and a Claude Code Hackathon winner. Anthropic features him as a speaker in its on-demand webinar "Claude Code for Healthcare: How Physicians Build with AI," where he is presented as a physician who uses Claude Code to build clinical applications.